**Where `MONGO_URI` lives: host-side handlers compared with the Path B sandbox**

The cookbook "Fraud Review Agent with MongoDB Atlas and Claude Managed Agents", in Anthropic's claude-cookbooks repository, connects MongoDB to an agent on Claude Managed Agents, Anthropic's hosted runtime for stateful, tool-using agents. Its support package, `managed_agents/mongodb_on_cma`, is setup boilerplate that holds what the notebook imports rather than reads. The package's README describes two different placements of `pymongo` and of the MongoDB credential, `MONGO_URI`.

| | Notebook's connection pattern | Path B |
| --- | --- | --- |
| Where `pymongo` is | In the notebook's host-side handlers | Inside a self-hosted sandbox |
| Where `MONGO_URI` is | On the developer's side of the boundary | In an ordinary container environment variable |
| Where it is defined | The notebook's handlers | The Docker image in `self_hosted_sandbox/` |

For the notebook's pattern, the README states that the credential "only ever lives on your side of the boundary". The `pymongo` code executes in handlers on the host, never in the agent context or in the agent's sandbox.

Path B arranges things differently. The `self_hosted_sandbox/` directory is a Docker image for a self-hosted sandbox that has `pymongo` installed, and the agent queries MongoDB from `bash` within it. There the credential is set as an environment variable of the container, so the statement about host-side handlers describes the notebook's pattern and does not describe this image.

The directory also differs from the rest of the package in kind. It sits alongside Python modules such as `config.py` and `tools.py`, but it is not a Python module itself, and nothing imports it.